**What do I actually send back for Claude's `wait` call? Does the slow tool's output go inside that answer?**

The output goes in its own block. In an async-tools loop on the Claude Messages API, the `wait` call gets an ordinary `tool_result` with text that describes the state. This Python picks it, where `late_results` holds final results of earlier slow calls and `running` holds unfinished ones:

```python
if late_results:
    wait_answer = "A result arrived."
elif running:
    wait_answer = f"No news. The wait ended after {held_seconds} seconds."
else:
    wait_answer = "No call is running."
```

`held_seconds` is how long you waited. In the next `user` message, put the results for the current response's calls first, `wait` included. The late final results follow them, each under its original `tool_use_id`.